Reviewing a pull request for a recipe app, Sun-hee notices that one teammate passes message text as plain strings while another wraps it in lists of objects. She wants to know whether one of them is wrong.

Both are valid in the beta Claude Messages API (`POST /v1/messages`). A message's `content` can be a single string or an array of content blocks, where each block has a `type`. The string form is shorthand for an array holding one block of type `"text"`. These two messages are equivalent:

```json
{"role": "user", "content": "Hello, Claude"}
```

```json
{"role": "user", "content": [{"type": "text", "text": "Hello, Claude"}]}
```

The array form becomes necessary when a message needs other block types, such as `"image"` for a photo of a dish, because a string only ever stands for one text block.